`input_tokens` in the `usage` of a Claude Managed Agents (beta) session counts uncached input tokens only, across all model calls in the session. `output_tokens` is the total output over those calls. `cache_read_input_tokens` counts tokens read from the prompt cache, and `cache_creation` splits cache-creation tokens by cache lifetime.

```json
{
  "input_tokens": 5000,
  "output_tokens": 3200,
  "cache_read_input_tokens": 20000,
  "cache_creation": {
    "ephemeral_5m_input_tokens": 2000,
    "ephemeral_1h_input_tokens": 0
  }
}
```

Here the 20000 cache-read tokens are not part of the 5000.